**Ran my test tickets through the Claude API, got numbers back, and now I'm staring at them. How am I supposed to know whether they're good?**

The numbers can't answer that alone. An evaluation script for ticket routing can return whether each predicted intent matched the actual one, plus the token usage of each call. Those values let you measure accuracy and cost per classification, but they don't define success.

A proper evaluation also needs clear thresholds and benchmarks that say what a good result is. Sample thresholds are 95 percent accuracy out of 100 tests and an average 50 percent reduction in cost per classification, across 100 tests, from your current routing method. Establish yours, then compare the script's output against them.